The Cognito Forms plugin for Claude, which creates forms and manages form data, lists ten tools on its Claude marketplace page. In the order shown there, they are `get_document`, `get_entry`, `get_entry_views`, `get_file`, `get_form_schema`, `get_forms`, `manage_entry`, `provide_mcp_server_feedback`, `set_form_availability` and `get_entries_in_view`. Seven of the ten tool names start with the prefix `get_`.